A team discussing a workshop can get its conversation read, nearby venues researched, and a planning timeline saved to Notes. These are the same three steps Claude performs on a Messages thread, with the Apple Note written by a Claude for Desktop extension on a Mac. The workflow is not limited to text messages, because Claude can connect to a variety of communication tools, among them Slack.